A `spend_limit` object is what `POST /v1/organizations/spend_limits` returns after setting a per-user override in the Spend Limits API (Claude Enterprise organizations only). It holds `type`, an `id` prefixed `spl_`, the timestamps `created_at` and `updated_at`, the `scope` naming the user, `amount` in minor currency units, `currency`, and `period`, whose only supported value is `"monthly"`.

```json
{
  "type": "spend_limit",
  "id": "spl_01RsTuVwXyZaBcDeFgHiJk",
  "created_at": "2026-05-11T10:02:44Z",
  "updated_at": "2026-05-11T10:02:44Z",
  "scope": { "type": "user", "user_id": "user_01AbCdEfGh" },
  "amount": "75000",
  "currency": "USD",
  "period": "monthly"
}
```